**One large Claude skill or several separate ones?**

A person with several different workflows to teach Claude should build a skill for each purpose and avoid packing them all into one do-everything skill. Brand guidelines for presentations, for example, would go in one skill and an unrelated research workflow in another. This recommendation for custom skills appears in Anthropic's best practices under the name "Organize by purpose."